An eleventh session on the development-only Compose stack of self-hosted Claude Managed Agents can find its tool calls on hold while ten other sessions are using sandbox containers. The ceiling comes from how many workers the stack starts. Ten are launched, and none of them runs more than one session's container at once. The held calls have not failed; they proceed when a worker is released and takes the waiting session. You can count the occupied workers by listing the sandbox containers:

```bash
docker ps --filter label=cma-server.sandbox
```